To get a terminal security review of a project from Claude Code, a user needs the latest version of Claude Code, so updating comes first. A customized version of the review command is also possible for anyone who follows Anthropic's documentation. With the update done, the user runs the following in the project directory:

```
/security-review
```